The `Tab Context` footer of the browser use tool (`browser_toolset_20260801`) is text that the Claude API generates to describe open tabs to Claude. Your application should not write it. Send the structured `browser_state` block, which lists the tabs, and let the API do the rendering. The footer is also deduplicated: identical tab state isn't rendered again on later results. Because of that, populating the block liberally costs nothing.